Seven Claude Opus model IDs work with structured outputs, the Claude Platform feature under which a response follows a JSON schema sent with the request:

- `claude-opus-5-6`
- `claude-opus-5-5`
- `claude-opus-5`
- `claude-opus-4-8`
- `claude-opus-4-7`
- `claude-opus-4-6`
- `claude-opus-4-5-20251101`

The last entry is the only Opus ID in this list that carries a date suffix.